Auditing why a Claude app earned a given score on an eval case means clicking through from the report to the conversation itself. In a `/claude-api build-eval` report, that click-through works only if the runner saved per-case transcripts in the directory of the variant (the app version) being examined, whether that is `baseline` or a `v<N>` directory. The report builder looks for those transcripts at `traces/<id>_rep<k>.json`.